**Q: Buyers on my Big Cartel shop keep getting confused about where I ship and when preorders arrive. Does the BigCartel Sales & CRO Skills - Automations.app plugin address that?**

It does, through the `improve-big-cartel-shipping-and-trust` skill. According to the plugin's listing in the Claude marketplace, this skill aims to reduce failed Big Cartel sales that are caused by unclear information in six areas: shipping regions, dispatch, taxes, returns, preorder delivery and trust signals. Both of your problems appear there, since where you ship falls under shipping regions and preorder timing falls under preorder delivery. The skill is one of 10 that the plugin includes.